`client.Organization.Plugins.Delete` deletes one of an organization's plugins in the Anthropic Go SDK. Its arguments are a `context.Context` and the plugin ID as a string, and there is no params struct in its signature. The method sends DELETE /v1/organizations/plugins/{plugin_id} and returns `*anthropic.DeletedPlugin` with an error, rather than the `*anthropic.Plugin` type that `Get` and `Update` return.

```go
client.Organization.Plugins.Delete(ctx context.Context, pluginID string) (*anthropic.DeletedPlugin, error)
```